Omar is a QA engineer writing a checklist for the practice chatbot his team is building. He needs to record what a user types to trigger an action, as opposed to chatting or pointing at a document, and he keeps mixing up the two special characters.

The chatbot is the CLI project from the Claude Academy course "Claude with Amazon Bedrock", built to show how Model Context Protocol (MCP) clients and servers work together. In it, users execute commands with a forward slash followed by the command's name:

```
/command_name
```

Here `command_name` is a placeholder for the name of the command to run. The other special syntax, `@doc_name`, mentions a document instead. Omar's checklist therefore gets two separate lines: `/` for command execution and `@` for document mentions.